`/create-docker-mcp-tunnel`, from Anthropic's mcp-tunnels plugin, opens with a preflight step that checks four things: Docker, Docker Compose, OpenSSL and outbound connectivity. Its third step, certificates, uses OpenSSL to generate a CA (certificate authority) and a server certificate. They are created with the exact extensions that the MCP tunnel, Claude's link to a private MCP server, requires.